**Conversation history for Claude in Slack**

Conversations with Claude in Slack are kept apart from claude.ai history. Slack and claude.ai each maintain their own conversation history, so a conversation begun in Slack is not listed among a person's claude.ai chats. When a user disconnects, their Slack conversations with Claude are deleted within 30 days.